**Q: It seems to me that an eval check like "the output contains this name" could pass on a made-up answer. Does skill-creator recognize that problem?**

Yes, and the `grading.json` schema of Anthropic's skill-creator plugin (`anthropics/claude-plugins-official`) uses exactly that case as its sample. The grader agent can add an optional `eval_feedback` field with improvement suggestions for the evals. The sample suggestion targets an assertion that the output includes a certain name:

```json
{
  "assertion": "The output includes the name 'John Smith'",
  "reason": "A hallucinated document that mentions the name would also pass"
}
```

The sample's `overall` comment names the general weakness: "Assertions check presence but not correctness." In the same sample file, that expectation is graded with `passed` set to `true`, so the grader passes the check and still flags it as weak.